**How AirOps chose a model for marketing content**

AirOps, a platform that helps marketing teams win visibility in AI search, puts every piece of content through dozens of checks before it publishes. The checks cover matters such as paragraph structure, source citations, and whether the core answer appears in the first 150 words. This process set two requirements for any model the company adopted: it had to produce content that met the standards, and it had to judge content against them before publication.

CEO Alex Halliday described the difficulty as a tension built into the work. Great organic content, he said, "needs to be a balance between brand, performance, and information gain. Most models fail to strike that balance, either struggling with creativity or instruction adherence."

To compare candidates, AirOps benchmarks models against an internal quality framework that weighs structure, accuracy, information gain and discoverability. According to Anthropic's case study on the company, Claude consistently scored highest on the dimensions that matter most for marketing content. Halliday singled out Opus, without naming a version: "Opus consistently outperformed on what matters for marketing: natural writing, instruction following, and voice consistency across long-form content."

A second finding concerned complexity. In AirOps workflows, one generation step may have to respect brand voice guidelines, SEO constraints, competitive positioning and factual grounding all at once. Halliday reported that the team found Claude reliably handled such requirements without losing coherence, and he called this a key factor for content workflows.

Beyond writing and evaluating, AirOps uses Opus and Sonnet models to help design and configure content workflows for customers inside its platform.